A woodworker ran a bulk price change on his Etsy shop and then saw that he had included the cutting boards, which were already priced correctly. He wants the earlier figures restored without retyping them.

The Bulk Edit Listings for Etsy plugin for Claude includes a skill for this moment, `undo-bulk-edit`. It undoes a bulk edit of Etsy listings and puts back the old prices, tags or materials. The skill is meant for when a seller says undo, revert or go back, or says that a bulk change was a mistake. The woodworker can therefore ask in those plain words for the price edit to be reverted. The same skill covers a bulk edit of tags or materials that turned out wrong.